**Q: Where are the official docs for the Zoom Probe SDK, and is there any sample code to look at?**

The probe-sdk skill in the partner-built Zoom plugin for Claude cites two official documentation addresses for the Zoom Probe SDK:

- https://developers.zoom.us/docs/probe-sdk/
- https://marketplacefront.zoom.us/sdk/probe/index.html

For sample code, it names the GitHub repository zoom/probesdk-web as the reference sample, at https://github.com/zoom/probesdk-web. The Probe SDK handles preflight diagnostics on user devices and networks before meeting or session workflows. The skill also links its own example files, `examples/diagnostic-page-pattern.md` and `examples/comprehensive-network-pattern.md`.